**`reconnect_max_attempts` and `reconnect_base_delay_ms`**

`reconnect_max_attempts` and `reconnect_base_delay_ms` are configuration values of the bot in the Zoom plugin's Meeting SDK Bot (Linux) guide, setting the reconnection limit and the base delay of the backoff. When a bot reconnects several times and then gives up, the guide advises raising the first (for example, 5 instead of 3) and raising the second if the network is slow. It also says to check server network stability and monitor CPU and memory usage, because insufficient resources can cause disconnects.

```cpp
int delay_ms = config.reconnect_base_delay_ms
               * (1 << (reconnectionAttempt - 1));
```